**We run several organizations under one parent. Can a single key delete projects in all of them through the Compliance API?**

For projects in the new projects experience, that depends on where and when the key was made:

* A Compliance Access Key created in claude.ai after June 2026 can delete them only in the organization where it was created.
* A key created at admin.claude.com can delete them in any organization under your parent organization, and so can most older keys that work across all organizations.

An organization's compliance settings can still refuse the delete with a 403. For instance, the error code `organization_requires_own_api_key` means that the request needs a Compliance Access Key covering only the project's organization.